The repository anthropics/riv2025-long-horizon-coding-agent-demo, home of the Long-Horizon Coding Agent Demo, is archived. It was built for the AWS re:Invent 2025 demo and is no longer maintained. Its README states that the code is provided as-is for reference, that there will be no further updates, bug fixes or security patches, and that issues and pull requests will not be reviewed.